**Which organization-provided MCP entries Claude Code skips**

When an organization lists the Model Context Protocol (MCP) servers it wants every Claude Code user to have, any entry naming a command to run gets skipped. HTTP and SSE servers are the types that can be supplied this way. An admin writing the list has no new format to learn, because each entry follows the entry shape used in `.mcp.json`. These rules belong to the managed setting called `managedMcpServers`.